**Routines and published artifacts: gone or kept when a Claude Tag channel is removed?**

Routines, which are the channel's scheduled tasks, are deleted when you remove a Slack channel from Claude Tag. So are the artifacts published from the channel, with two exceptions that can remain:

- Artifacts that a person now owns
- Artifacts that were published before the channel got its current ID

Routines and artifacts are deleted in the background, unlike the channel's settings and Bundle attachments, which are gone at once. The removal can't be undone. It is the same whether an organization owner performs it in claude.ai or you call the Claude Tag API, a beta available only to Claude Enterprise organizations.